**When tool descriptions crowd out the conversation**

Amara, a platform engineer, has connected many MCP (Model Context Protocol) servers to her company's third-party (3P) deployment of Claude Desktop. The tools' descriptions take up much of the context window before anyone types, so she has been removing servers that people still want.

Claude Desktop v1.21459.0 (2026-07-14) added the `toolSearchEnabled` key for 3P deployments. When it is enabled, Code and Cowork sessions load MCP tool schemas, the definitions of each tool, on demand instead of placing every schema in context up front. That helps when many configured tools would otherwise crowd the context window.

There is one requirement: the inference endpoint must forward `anthropic-beta` request headers. Amara should check that her endpoint passes those headers along before she enables `toolSearchEnabled`.